Amazon S3 buckets used with Enterprise Frontier Safeguards (EFS, in beta) don't have a single deadline for Sealed Safety Data that fails to arrive. That data consists of encrypted prompts, responses, and model reasoning, and Anthropic deletes it if it hasn't reached your bucket. On Claude Platform, the deletion happens about 72 hours after the request. On any other platform, it can happen as early as about a day after the request.